An error shown on an Anthropic OpenTelemetry destination can be an old one, because successful deliveries leave the recorded failure in place. Comparing two timestamps tells you whether anything has gone through since: when `last_success_at` comes after `last_error_at`, a delivery succeeded after the failure. The failure time is always updated at the same moment as its message, `last_error`. The Anthropic Terraform provider reports these three values in `delivery_health.traces` on `anthropic_telemetry_destination`.